**`SDKConversationResetMessage` and `ConversationResetMessage`**

`SDKConversationResetMessage` is the message that the TypeScript Claude Agent SDK emits at each conversation reset, and `ConversationResetMessage` is its Python counterpart. A reset happens in streaming input mode, where one `query()` call carries many user turns, when the app sends `/clear`, `/reset`, or `/new`, and it restarts the running cost totals. The message lets an app detect resets from the stream. Python SDK versions before v0.2.137 dropped it in the iterator, so apps on those versions count resets themselves from the `/clear` turns that they send.